**Q: Do `domain_read_only` and the domain-entry version of `credential_host_restricted` need separate pages in our on-call runbook?**

They can share one escalation path. In the Claude Tag API, a beta for Claude Enterprise organizations only, both codes point to a domain entry (a Bundle's allow or block rule for hosts) that the API can't modify. For both, make the change in claude.ai, and go to your Anthropic account team if the entry isn't listed there.

The triggers differ, so record them separately. `domain_read_only` means that you tried to update or delete a read-only entry itself. `credential_host_restricted` on a domain entry means that you tried to allow a host that an unchangeable block entry covers, and it has one more fix: drop that host from the request.